**My skill folder is called `Synced` and Claude Code ignores it. The SKILL.md looks fine. What gives?**

The name is the problem: `synced` is reserved, in any capitalization, so `Synced` and `SYNCED` are affected too. Claude Code uses `~/.claude/skills/synced/` to hold skills downloaded from claude.ai, and it skips any skill you author under that name in the enterprise, personal, and project locations. Rename the folder to something else:

```bash
mv ~/.claude/skills/Synced ~/.claude/skills/check-sync
```

Moving the folder from `~/.claude/skills/` into a repository's `.claude/skills/` won't help, since the project location skips the name as well.